**Knowing when a tenant's domains have changed**

After a merger of two offices, Howard, a tenant admin for Claude for Government, asked Anthropic to add the second office's domain to his tenant. He has been checking back every day to learn whether the change went through and whether the right name was entered.

An automatic message answers both questions. Release 2026.09.24.1 added an email to a tenant's admins, sent when Anthropic staff change the tenant's registered domains. The email lists the domains before and after the change.

Howard can wait for that email and compare the two lists: the second office's domain should be in the "after" list, and the existing domains should appear in both. The email goes to the tenant's admins, so his fellow tenant admins learn of the change as well.